Threads in a Claude Managed Agents (beta) workflow run can be running agents you set up beforehand or agents that the workflow, the program written by the session's agent, defined itself. Seeing an `id` and a `version` means the agent is one you listed, as in the `predefined_agents` list of `workflows` in `multiagent`. Threads of listed subagents show both values as well. Seeing `type` `inline` with no `id` or `version` means the workflow defined the agent. All of this is read from the thread's `agent` field (`Agent` in the C# and Go SDKs).